**Doesn't anomaly detection cover stolen keys?**

*I heard Anthropic watches for unusual usage on self-hosted Claude Managed Agents environments. Can I count that as our leak detection for the worker's key?*

Don't count it that way. Anthropic can detect anomalous usage patterns, but noticing odd traffic and knowing that a key was compromised are different, and Anthropic cannot know the latter. The key in question is the environment service key, `ANTHROPIC_ENVIRONMENT_KEY`, which lets a worker poll the environment's work queue and submit results back to sessions. In self-hosted Managed Agents (beta), storing and rotating it is your responsibility. If you suspect a leak, revoke the key and generate a new one immediately; the revocation applies on the worker's next call.